**The error `invalid upstream (must be scheme://host:port)`**

This message appears at config load when the proxy of a Claude Platform MCP tunnel (research preview) finds an upstream URL with a path attached, such as `http://10.0.0.5:8080/mcp`. The fix is to trim the entry to scheme, host and port, here `http://10.0.0.5:8080`, keeping the port because it cannot be omitted. The place to look is the values of the proxy's `routes` map. Request paths still reach the upstream MCP server, since the proxy forwards them unchanged.